Tomás, a contractor adapting an example prompt for a client's project, needs to know which blanks to fill in before the text can be sent to an agent. The prompt is the memory_distill `work_request.md` template in Anthropic's claude-cookbooks repository, written for Claude Managed Agents, and it has four placeholders.

`{mem_dir}` is the memory directory that the agent writes into. `{input_paths}` stands for the transcript files, and it sits inside `<inputs>` tags:

```
<inputs>
{input_paths}
</inputs>
```

The other two, `{analyzer_name}` and `{organizer_name}`, hold the names of two predefined agents. They appear in quotation marks in the template:

```
You have two predefined agents. "{analyzer_name}" reads one transcript and adds what it learned to memory. "{organizer_name}" tidies the whole memory once the analyzers are done.
```

Tomás substitutes one directory, one list of files and two agent names.